"We can flip the settings back afterwards," says an engineer at a language-learning company, about to create a workspace dedicated to one corporate client with its own storage bucket. At least one setting cannot be flipped back.

On Claude Platform, such a workspace uses Enterprise Frontier Safeguards (EFS) and is linked to the client's approved user profile. EFS changes how the workspace behaves, and one change is that Access Transparency turns on permanently for it. EFS also has a rule against protected health information.

Before creating the workspace, the Organization Admin reads what EFS changes and that rule, and decides with both in view. Other choices made at this point are also lasting: the workspace's customer can't be changed or removed, and attaching the client's encryption key is permanent.